A delivery director has limited time to approve the first stage of a language port. He doesn't want thousands of lines of dependencies dumped on him, he doesn't want work racing ahead unapproved, and he needs to plan his calendar for what follows.

The dependency-map prompt of the Claude Code Migration Kit (`prompts/01-dependency-map.md`) ends with Claude stopping to report. Claude shows the counts, the cycle list at both granularities (files, and the target's crates, packages or modules) and the file paths, but not the whole map. Nothing downstream gets built until the human signs off. The report closes with an estimated duration for the next step, the gap inventory. That estimate is given in wall-clock minutes and active-attention minutes, derived from the counts just gathered.